A developer has just added prompt caching to a recipe-suggestion app that has not launched yet. The app sends the same long cooking guidelines to the Claude API on every call. With no traffic so far, there are no past usage numbers to show whether those guidelines are being reused or billed as fresh input.

A cache probe answers the question. It is a scratch script, written for the project's own stack, that checks whether prompt caching works by making real calls and reading the usage that comes back. The probe is the method to use when no usage history exists.

The developer writes a short script that sends one representative recipe request twice, byte-identical, and prints the usage meters for both responses. If the second response reports zero `cache_read_input_tokens`, the script exits non-zero. Caching on the Claude API should be verified from usage figures like these, because code review does not confirm it.